**I'm writing the error classifier for our refresh client. What exactly should the `503` branch test?**

Test two marks. On a Linked billing token refresh (Claude Platform OAuth, beta), a `503` is a refusal only when the response has a `retry-after` header and also has `"type": "error"` at the top level of its body.

With both marks, nothing was revoked: wait at least as long as `retry-after` says, then send the same refresh token again.

If either mark is missing, route the response to your branch for any other `5xx`. There the refresh might have worked and replaced the token, so waiting is wrong. Send it once more, right away, so that `auth.claude.com` receives it within 30 seconds of replacing the token.